An analyst at a grocery chain wants an agent to name the stores that missed their weekly target. Each store's report is long, the answer is a few names, and she has been trimming the reports by hand so that Claude reads less.

Programmatic tool calling in the Claude Messages API removes that chore. Claude writes a script that calls her tools, and the code execution tool runs the script in a container. Each tool result goes to the script. Only what the script prints reaches Claude, so the bulky reports stay out of Claude's input tokens.

She adds the code execution tool, gives callable tools an `allowed_callers` field, returns the container's ID with her tool results, and describes each result's shape. The feature runs on the Claude API, Claude Platform on AWS, and Microsoft Foundry deployments hosted on Anthropic. Claude Haiku 4.5 doesn't support it.